Config checks, plan review, example config, documentation, guidance for a trial and an account of what is proven on the Eksplane AWS/EKS platform all come from one read-only service reached at eksplane.xyz. That service is the Eksplane MCP server, which ships alongside the skills in the Eksplane plugin on the Claude marketplace.